Mid-class, a co-teacher moving among three reading groups needs to see what each group gets without hunting through paragraphs. The ELA plan from the `k12-lesson-differentiation` skill (anthropics/k12-teacher-skills) puts this in Tier Design, which must be one `table` block and never three labeled paragraph stacks. Its columns are Below (Group A), At (Group B) and Above (Group C), and it has four rows:

- **Grounded in:** the prerequisite standard for Below, the forward standard for Above, and "—" for At.
- **Scaffolds / extension:** fragments of at most 25 words per cell, covering Below scaffolds, At supports and the Above extension.
- **Conferring move:** one specific prompt per tier.
- **Worksheet tasks:** the printed tasks on that tier's student material.

A cell may hold "—" wherever a field does not apply to that tier.